**I removed the `AnthropicVerification` role from our AWS account to disconnect it from Anthropic. That unlinks it, doesn't it?**

It doesn't. Revoking the verification access that you granted Anthropic in your cloud leaves the account linked in Anthropic's Verification Portal. This holds for AWS accounts, Google Cloud projects, and Azure subscriptions alike.

Removing access and unlinking are separate actions. You can do the first yourself at any time, using the steps under **How to revoke** on the account's page. Unlinking requires your Anthropic account team or Anthropic support, so contact one of them. In the meantime, your AWS account can't be refreshed in the portal unless you grant the access again.